Portfolio Exit Readiness Analysis is an illustrative private equity scenario from Claude Academy for the Databricks connectors. Asked which portfolio companies are ready for exit, Claude might first use Genie, Databricks's natural language to SQL interface, to find companies held more than 3 years and their latest financials. It might then call `calculate_normalized_ebitda()` and `compute_portfolio_irr()`, which are example Unity Catalog functions belonging to the scenario's firm. Finally, Claude might use Genie to query market comparables and apply sector multiples for valuation ranges.